**How much orchestration code does multiagent take?**

*I've built agent fan-out by hand before: a dispatcher, a session per worker, merged streams. What's the equivalent in Claude Managed Agents?*

You write none of it. In a Claude Managed Agents (beta) multiagent session, the coordinator agent receives delegation tools automatically and decides for itself when to use them. Your client creates one session and reads one stream, as it would with a single agent.

With the Python SDK, given `agent` (created with a `multiagent` block) and `env` (your environment), you make a single session call:

```python
session = client.beta.sessions.create(
    agent=agent.id, environment_id=env.id, async_tools={"type": "enabled"},
)
```

To guide the delegation, describe in the coordinator's `system` prompt when it should hand work off.